**I thought each tool call got exactly one `tool_result`. How do updates work?**

*Long-time Messages API user. A colleague says Claude can now see intermediate output from a test suite.*

With async tools, one call can receive several results. You answer first with `status: "running"`, and any later `tool_result` for that call is a late result. A progress update is a late result that is itself still running: original `tool_use_id`, new output in `content`, same status.

```json
{
  "type": "tool_result",
  "tool_use_id": "toolu_01",
  "content": "Job 12: 120 of 228 tests done so far. FAILED test_login",
  "status": "running"
}
```

Claude learns about `test_login` before the suite finishes. Two results for one call need a response from Claude between them, and async tools need no beta header of their own.